The bullet symbol guidelines of the Pitch Agent's pitch-deck skill, in Anthropic's anthropics/financial-services repository, match symbols to contexts. A ✓ (checkmark) marks included or positive items, meaning within scope or features present. A × (cross) marks excluded or negative items, meaning outside scope or features absent. A • serves neutral lists and commentary, 1. 2. 3. serves process steps and rankings, and ‣ or – serves sub-bullets. Usage is to be adapted to the template's existing conventions.